**Would `DOC_TEST_MODE` give me a realistic small-scale trial of the orchestration mode example?**

It would not. In Anthropic's Python orchestration mode example for the Claude API, that environment variable exists only so the automated docs harness can confirm that the file compiles and completes quickly. Setting it shrinks the limits this way:

```python
DOC_TEST_MODE = bool(os.environ.get("DOC_TEST_MODE"))
MAX_TOTAL_SUBTASKS = 2 if DOC_TEST_MODE else 200
MAX_SUBAGENT_TURNS = 1 if DOC_TEST_MODE else 15
MAX_MAIN_TURNS = 1 if DOC_TEST_MODE else 30
```

The main loop and each subagent loop get a single turn, and the cap on subtasks queued in one Workflow tool call drops from 200 to 2. The full orchestration, in which work fans out to parallel subagents, doesn't run under those limits. Leave the variable unset when you run the example yourself.